**Q: In Claude Desktop on 3P, `curl` in a task goes through the proxy on my Mac. On my colleague's Linux machine, with a system proxy set, it doesn't. Is that a bug?**

That is the expected behavior. Commands that the agent runs in a task execute in the sandboxed shell, an isolated environment whose proxy handling depends on the platform.

- **macOS and Windows:** the sandboxed shell follows the OS proxy settings. That includes a PAC (proxy auto-configuration) script, which the sandbox itself evaluates per request. On Windows, it follows only the user's own proxy settings, not a proxy that policy sets for the whole PC.
- **Linux:** no proxy settings reach the sandboxed shell, and its commands connect directly.